Checking whether a Claude 5 generation model ID can drive a desktop? Look for it here: `claude-haiku-5-5`; `claude-sonnet-5`, `claude-sonnet-5-5`, `claude-sonnet-5-6`; `claude-opus-5`, `claude-opus-5-5`, `claude-opus-5-6`; `claude-mythos-5`, `claude-mythos-5-1`, `claude-mythos-5-2`; `claude-fable-5`, `claude-fable-5-1`, `claude-fable-5-2`. Being on the list doesn't mean a model takes every tool version; Claude Opus 5.5 on the Claude API, for example, accepts only `computer_toolset_20260801`. Each of these IDs is listed as supporting the computer use tool.